A used-bicycle marketplace lets sellers snap photos and type a few notes, then drafts the listing for them. The product manager also wants a redrawn hero picture and commentary on this spring's component releases. Her developer checks what Claude Opus 4.7 can cover.

Claude Opus 4.7 takes text and images as input and returns text. Photos plus notes can go in, and a written listing comes out. The redrawn picture falls outside that, because the output is text.

Recent releases run into the model's cutoffs. Its training data cutoff is January 2026, and so is its reliable knowledge cutoff, the date through which a model's knowledge is most extensive and reliable. For parts launched after January 2026, the developer should put the specifications into the request as text or images instead of depending on what Claude Opus 4.7 already knows.